**WeInc for Claude: an overview**

WeInc is a plugin in the Claude marketplace, filed under the Websites category. Its listing describes the purpose this way: "A live website with its own link in seconds, right from Claude." The user supplies the input in one of two ways, either by describing their business or by pasting a page from the chat, and WeInc puts the result online.

The plugin shares its name with its maker, a developer called WeInc. It carries the Verified developer tier. In the Claude marketplace, that label marks plugins from developers whose identity Anthropic has verified.

Three items come with the plugin: make-website, own-domain and put-page-online. Each one is written for a particular kind of request.

The first, make-website, applies when someone asks for a site. The listing gives sample phrasings such as "make me a website", "build a site for my business", "I need a landing page" and "a page for my event". WeInc states that this item builds a live-ready WeInc site in seconds. The remaining two items deal with giving a site its own address and with publishing a page that already exists in the conversation.